A design-software company adds drag-and-drop sorting to the admin page where staff manage their Slack assistant's add-ons. Users move an item to the top and save, but after a refresh it is back where it was.

The page calls Update Bundle Plugins in the Claude Tag API (beta, available only to Claude Enterprise organizations), and that request can't reorder a Bundle's plugins. A Bundle is the set of instructions and access attached to Slack channels or workspaces. Plugins that you keep hold their existing order. Added plugins come after them, in the order sent.

For example, if the Bundle holds A then B, and the request lists D, B, C, A, the stored order is A, B, D, C. The page can drop sorting for existing plugins and display the list that Get Bundle Plugins returns.